An accounting-assistant platform serves forty firms from one Google Cloud project, some through a `us` endpoint and some through another region. While drafting an outage runbook, the developer asks which firms would be hit if someone broke access to the `us` bucket.

Under Enterprise Frontier Safeguards (EFS), the beta feature on Claude Models on Google Cloud (Google managed) that stores retained data in the platform's own bucket, storage is shared per region. All end customers in the project share its bucket and its encryption key for each region, even though each has a separate user profile.

An unavailable bucket or key therefore affects every end customer who uses it, and no one else. Losing the `us` bucket touches all the firms that use that bucket. One key can serve several regions, so the runbook should also list which firms depend on each key.